**Keeping a hook's exit code when adding a logging wrapper**

Exit codes determine the basic outcome of a Claude Code hook, a shell command run on a session event. Code 0 means success, code 2 is a blocking error that prevents the action, and other codes are non-blocking errors. A wrapper placed around a hook's tool can both record that code and pass it along: `CODE=$?` stores it, `echo "Exit: $CODE" >> "$LOG"` logs it, and a final `exit $CODE` returns it. Anthropic's example debugging script log-wrapper.sh, from its December 11, 2025 article on configuring hooks, ends this way.